**When a local dev server can't bind a port on macOS**

A local dev server on macOS may be unable to bind a port. Claude Code 2.1.281 improved its sandbox guidance for this case, so that Claude directs attention to the relevant sandbox setting when the bind fails. The setting that it names is:

```
sandbox.network.allowLocalBinding
```